# Spend Limits Compared: Claude Enterprise and Claude Console

The Anthropic Terraform provider caps metered spend with the `anthropic_beta_spend_limit` resource. Its `scope` attribute states what a limit applies to, and the permitted choices depend on the kind of organization.

| | Claude Enterprise | Claude Console |
|---|---|---|
| Scopes it sets | `user` | `organization` and `workspace` |
| Attribute inside the block | `user_id`, the tagged ID of the member | `workspace_id`, the tagged ID of the workspace; `organization` lists no attributes |
| Automatic raise possible | Yes, on a member's per-user limit | No |

All three nested blocks are optional in the schema, but any pairing of organization type and scope outside those in the table returns 400. Console organizations face a further condition. Setting `organization` and `workspace` limits through the API is in an early access preview, and access is requested by contacting the Anthropic account team.

Two read-only attributes also divide along these lines. The first, `auto_raise`, describes an automatic raise on the limit and is `null` when there is none. Only a Claude Enterprise member's per-user limit can carry one. The raise is set when that member's spend-limit increase request is approved automatically, and Anthropic reverts the limit some time after the raise's `expires_at` datetime.

The second, `is_enabled`, varies only for an `organization` limit. This Boolean turns `false` when extra usage is switched off for the organization. The configured `amount` survives that state and takes effect again once extra usage is switched back on. On `user` and `workspace` limits the value is always `true`.